`geometry_path` is a line-item field in the claude-for-manufacturing intake form contract, and two of its states have special handling. When it is `A`, no design step runs, so any price on the line is a ROM, never a firm quote, and the customer quote says so. When the field is absent, as on a version 5 form, `rfq-to-quote` classifies the line itself from `source_documents`, the list of every file in the customer's package, before the design step, and says that it did.